How does your server log in to its database? The answer matters before any upgrade of self-hosted Claude Managed Agents. A token-based login, or any other login that isn't a SCRAM password, can't be combined with required channel binding, and the server won't start while the two appear together. For those logins, search each connection string in your database settings for `channel_binding=require` and remove it.